**Q: We guard some actions with a hook that calls an MCP tool. If that call fails, can I make the Claude Agent SDK for TypeScript stop the action?**

Yes. Version 0.3.328 of the SDK added an `onFailure` field to `mcp_tool` hooks in the `Settings` type. Add it to the hook's definition with the value `"block"`:

```json
"onFailure": "block"
```

With that value, a hook whose call fails blocks the action that it guards, so the guarded action does not go ahead when the MCP tool call could not be completed. The field was added for hooks of the `mcp_tool` kind, and it appears in the SDK's `Settings` type from 0.3.328 on.